**Q: We'd prefer not to hand out gateway keys at all. Can developers use their normal work logins to reach our LLM gateway from Claude Code?**

Yes, through the Claude Code setting `inferenceIdpOidc`, which lets developers sign in with their company accounts. Three conditions apply:

- Developers run Claude Code v2.1.347 or later.
- You distribute the gateway configuration through managed settings, the centrally delivered configuration, instead of having developers set values themselves.
- Your gateway accepts tokens from your organization's identity provider.

With company-account sign-in, developers don't need `apiKeyHelper`, `ANTHROPIC_AUTH_TOKEN`, or `ANTHROPIC_API_KEY` to authenticate to the gateway.